**Q: What kinds of tools can the Bio-Research plugin hook up to? Full list, please.**

The Bio-Research plugin in Anthropic's anthropics/knowledge-work-plugins repository defines nine connector categories. Each has a placeholder that plugin files use to mean whichever tool the user connects in that category:

1. Literature: `~~literature`
2. Scientific illustration: `~~scientific illustration`
3. Clinical trials: `~~clinical trials`
4. Chemical database: `~~chemical database`
5. Drug targets: `~~drug targets`
6. Data repository: `~~data repository`
7. Journal access: `~~journal access`
8. AI research: `~~AI research`
9. Lab platform: `~~lab platform`

The plugin's CONNECTORS.md names at least one server for every category. The lab platform entry, Benchling, is only a placeholder, because its MCP URL is not yet configured.